The things people use are produced by equipment and engineering processes, and intelligence can be built into that equipment and those processes. The term for this in claude.com's customer story about UST is physical AI. According to that story, the digital transformation company UST, whose clients include manufacturers, was using its partnership to bring Claude into this area.